**If the numbers tie out, I assume the review checklist in Anthropic's journal-entry-prep skill doesn't care much about the memo or the backup. Is that fair?**

That's mistaken. The review checklist in the journal-entry-prep skill, from Anthropic's Finance & Accounting plugin, has the reviewer confirm several things beyond the arithmetic before approving. The entry's description must be "clear, specific, and sufficient for audit purposes." Department, cost center or project coding has to be correct. The treatment should be consistent with prior periods and with accounting policies. Supporting documentation needs to be both complete and referenced. An entry with balanced debits and credits but a vague description, or with incomplete support, would still leave checklist items unmet.